**Finding the right field spelling for your SDK language**

A Go or C# developer configuring Claude for Slack capitalizes every name: the object is `Settings`, and its fields are `Enabled`, `Instructions`, `Model`, `EnvironmentID`, `GuestPolicy` and `ReplyMode`. Someone working in Java or PHP writes `guestPolicy` and `replyMode`. Those two languages differ on one field, the one for where sessions run, which PHP spells `environmentID` and Java spells `environmentId`. Each of these is a language's name for a setting in the Claude Tag API, a beta available only to Claude Enterprise organizations.